**Q: Git keeps throwing different errors when Claude Code runs it with Bash sandboxing on: GPG signing, lock files, unlink failures. Is there one setting that fixes all of them?**

There isn't a single switch. The fix depends on the message, and most of these involve doing the step outside the sandbox or outside Claude Code:

| Error | Fix |
| :- | :- |
| `gpg: signing failed: No secret key` | Commit outside the sandbox |
| `unable to unlink old` | Finish outside Claude Code |
| `could not lock config file .git/config` | Run the command outside Claude Code |
| `Unable to create '…/index.lock'` | Restart at the repository root |

To see which error you have, press `Ctrl+O` and read the failed command's output in the transcript viewer.